A platform engineer runs Claude Code without a person watching, inside a disposable container. The nightly job's attempt to remove its own working directory keeps getting denied, even in `bypassPermissions` mode.

That command is a critical-path removal, a delete of a location such as `~` or the working directory, and away from the terminal there is no approval prompt for it. In a `-p` run or an Agent SDK session in `bypassPermissions` mode, her `--permission-prompt-tool` or her `canUseTool` callback decides by default. Her job has neither. In that case, or under `--permission-prompts none`, Claude Code denies the removal unless a `PermissionRequest` hook allows it.

She can supply a permission prompt tool or callback to make the decision, and keep `--permission-prompts none` out of the job. Alternatively, she can add a `PermissionRequest` hook that allows the removal.